Priya runs Claude Code from a build script on a shared CI box. She wants each run to be predictable: no surprise tool servers connecting, nothing left running in the background when the job ends, and a hung command that simply dies when its time is up.

The `--bare` flag fits this. Claude Code 2.1.286, released September 30, 2026, changed `--bare` in three ways. It connects only the MCP servers (external tool servers) that are named on the command line, it sends the model no system reminders, and it starts no background tasks. The same release changed timeouts under the flag: a shell command that hits its timeout is stopped instead of being moved to the background.

Priya should add `--bare` to her invocation, name every MCP server she needs on that command line, and confirm her version first:

```
claude --version
```